**Code review: a Python backend for `memory_20250818`**

The Claude API memory tool, `memory_20250818`, runs client-side: Claude asks for a file operation through a tool call and this application carries it out locally. We control where and how the data is stored, so the checks on each request are ours to write. The submitted draft:

```python
def _resolve(self, path: str) -> Path:
    return self.base / path.removeprefix("/memories/")

def _str_replace(self, path: str, old_str: str, new_str: str) -> str:
    p = self._resolve(path)
    p.write_text(p.read_text().replace(old_str, new_str))
    return f"Replaced in {path}"
```

**Comment 1: path traversal.** A path containing `../../etc/passwd` climbs out of `self.base`, the memory directory. The Claude Cookbook's handler removes the `/memories` prefix, resolves what remains against the base directory, and raises if the result lands outside it:

```python
def _resolve(self, path: str) -> Path:
    rel = path.removeprefix("/memories").removeprefix("/") or "."
    resolved = (self.base / rel).resolve()
    if not str(resolved).startswith(str(self.base.resolve())):
        raise ValueError(f"path escapes memory directory: {path}")
    return resolved
```

**Comment 2: silent edits.** The draft reports success when nothing matched, and it rewrites every occurrence when several did. The Cookbook sample checks both cases before writing:

```python
content = p.read_text()
if old_str not in content:
    return f"Error: old_str not found in {path}"
if content.count(old_str) > 1:
    return f"Error: old_str appears {content.count(old_str)} times; be more specific."
p.write_text(content.replace(old_str, new_str, 1))
```

That sample also catches exceptions in its dispatcher and hands them back as `Error: ...` strings, as it does for unknown commands, so the `ValueError` above comes back as text.

**Comment 3: no size limits.** Blocking traversal is not enough for production. Add a cap on the size of each file and another on the total size of the memory directory before this ships.